**In a Claude batch, do `model` and `max_tokens` sit next to my ID field or somewhere else?**

They are nested one level down. A Message Batch, the Claude API's form of batch processing, is created in the Anthropic Python SDK from a list of requests. Every request object has two keys. `custom_id` is the identifier that you give the request, and `params` holds the same request parameters that the standard Messages API takes, such as `model`, `max_tokens` and `messages`.

```python
from anthropic import Anthropic

client = Anthropic()

client.messages.batches.create(
    requests=[
        {
            "custom_id": "my-second-request",
            "params": {
                "model": "claude-opus-5-6",
                "max_tokens": 1024,
                "messages": [{"role": "user", "content": "Hi again, friend"}],
            },
        },
    ]
)
```

Each further request in the list repeats that shape with its own `custom_id` and its own `params`.